A compliance review case, the record of messages that Anthropic flagged and sent out for review, may be reviewed by the caller's end customer rather than by the caller. If the caller tries to submit a conclusion on such a case through the Claude API, the beta Respond to Review Case endpoint refuses the request with a 403. Error-handling code can recognize this situation by reading `error.details.error_code`, where the value is `case_reviewed_by_end_customer`.